Halfway through wiring up a brewery's batch-tracking assistant, a contractor fills in a variable called `session_id` with a value copied from an earlier terminal run. The value begins with `agent_`, and he wonders whether it is the right one.

It isn't, and the prefix shows why. In Claude Managed Agents (beta, header `managed-agents-2026-04-01`), an agent's ID starts with `agent_`, while a session's ID starts with `sesn_`. The `agent_` value is what the Python SDK's `client.beta.agents.create` returns as `agent.id`. A session is created afterward for that agent and has its own ID, which is the one that the event calls take:

```python
session_id = "sesn_..."

with client.beta.sessions.events.stream(session_id) as stream:
    for event in stream:
        print(event.type)
```

The same `sesn_` value goes to `client.beta.sessions.events.send`. The contractor keeps both IDs and labels them by prefix.